Before enabling an automated reviewer, Dana, who administers GitHub for a mid-sized publisher, had one question: could it change her team's code without anyone asking? She had also noticed that the app she was about to install requested more permissions than a commenting bot seemed to need.

She was setting up Code Review, the Team and Enterprise feature in which Claude reviews GitHub pull requests. Inside a review, access to the repository is read-only, and a review doesn't push commits. A bug that it finds arrives as an inline comment.

The longer permission list belongs to the Claude GitHub App, through which reviews reach the repository. The app holds a broader permission set that other Claude features share. Dana therefore has two things to consider separately: the read-only access inside a review, and the wider permissions of the installed app.